**Terminal prompt suggestions during background work**

Prompt suggestions in the Claude Code terminal slow down when nobody seems to be at the keyboard. Claude Code 2.1.325 (November 13, 2026) changed them to refresh less often once 8 turns in a row have been started by background or scheduled tasks. This saves usage until you press a key or come back to the terminal.